The default `anthropic-version` header is attached earlier in the Claude API Java SDK release for API version `2026-10-21`. The client adds it before interceptors run. In v2, the backend added it after them. An interceptor written for v2 is affected if it sets the header this way:

```java
request.toBuilder()
    .putHeader("anthropic-version", version)
    .build();
```

Because the default is already present, this call now adds a second value to the header. Switch the call to `replaceHeaders`.